**Q: Finding participants and keeping them is always our hardest part. Does Anthropic's clinical-trial-protocol skill write anything on that, or on diet and activity rules?**

It covers both. In the clinical-trial-protocol skill (anthropics/healthcare), Section 5.5, Strategies for Recruitment and Retention, describes how participants will be identified, such as through clinic populations, registries, advertisements or referrals. It notes that recruitment materials are subject to IRB (institutional review board) approval. Retention strategies include regular communication, flexible scheduling, minimizing participant burden and reimbursement for time or travel. It also gives the target enrollment rate and the enrollment period duration.

Diet and activity belong to Section 5.3, Lifestyle Considerations. That subsection lists dietary and activity restrictions, if any, and for contraception it refers back to the inclusion criteria.